The Xata plugin in the Claude marketplace lists one item under "What's included": a connector that is also named Xata. That connector connects to api.xata.tech. The plugin that contains it is described as a way to manage Xata projects, Postgres branches, schemas, data, and platform resources through the Xata MCP server.